A grant writer hands Cowork a long research task and glances back now and then. She can't tell whether Claude is waiting for her answer or has simply gone quiet, so she scrolls through the whole conversation to check.

In third-party (3P) deployments, Claude Desktop v4.23118.0 (2026-11-05) changed the line in Cowork and Chat that shows what Claude is doing, and reading it answers her question. It says "Needs your input" while a task waits for her, which is her cue to respond. It says "Nothing new from Claude for 2 minutes", counting up, once Claude has sent nothing for two minutes while no tool is running. A stretch in which a tool is still running doesn't meet the condition for that second message.